"I upgraded the SDK, but nothing about my Claude calls shows up on our dashboard. Where do I tell Anthropic the dashboard's address?" asks an engineer maintaining a warehouse inventory chatbot.

The address belongs in the engineer's own application. With OpenTelemetry tracing, the Anthropic SDK emits its spans (records of single operations, such as one request) inside the developer's application. Delivery is a separate job: the application's own OpenTelemetry exporter sends those spans on to the observability platform.

The fix is on the application side. The engineer registers a tracer provider, the object that creates spans and passes them to the exporter, before the first call to be traced. A console exporter prints spans locally, which confirms that the SDK is emitting them. Replacing it with an OTLP exporter that points to the observability platform gets the spans onto the dashboard.